A logistics firm's operations team tracks all its work in one ticket queue. Its route-planning assistant runs on Claude's most capable models, and a developer wants anything flagged by safety monitoring to land in that queue.

Enterprise Frontier Safeguards, a Messages API feature for eligible organizations using those models, puts review with the firm. It provides Zero Data Retention (ZDR). Sealed Safety Data, the encrypted copies of prompts and responses, is written to storage the organization owns. Anthropic Human Review is always off, so the organization's own team reviews the flagged cases that automated safety monitoring finds.

The Safety Cases API connects the queue: the firm's tools can list Safety Cases, read their flagged messages and send the team's response. Should the firm resell the assistant, an approved company can offer Enterprise Frontier Safeguards to its own eligible customers.